**When Hermoso Ad Research hands back a competitor list or says whether my copy passes Meta's rules, who actually wrote that? I assumed a human analyst at Hermoso.**

A human analyst is not the author. In the Hermoso Ad Research plugin from the Claude marketplace, an AI model run by Hermoso AI writes the analytical output. That covers five kinds of result: competitor lists, teardowns, research summaries, video breakdowns and policy verdicts. A policy verdict is the outcome of checking ad copy against Meta's advertising standards, so when you read one, you are reading what Hermoso AI's model concluded about your copy.